task-manager-sample is a full-featured task management application among Zoom's official Team Chat samples, built around CRUD operations (create, read, update and delete). The sample selection guide in the Zoom plugin for Claude recommends it if you want a full CRUD application, need complex state management, or want to see production architecture.